# Runbook entry: a proxy rejects large Claude API trace payloads

**Applies to:** OpenTelemetry tracing for the Claude API and the Anthropic SDK with Full content, the content mode that puts model prompts and responses in spans (the individual steps of a trace).

**Symptom:** Your observability platform, or a proxy in front of it, refuses large requests that carry spans.

**Background:** By default a span carries at most 0.75 MB of content. That size stays under the 1 MB request limit that many platforms and proxies enforce, and it has room for a 200k-token context window of English text. A destination whose **Provider** is a partner platform gets a limit, set by the Console, that the partner accepts.

**Fix:** Lower the content limit on the side that emits the rejected spans.

For spans from the API, the limit belongs to the destination. When you add the destination in the Claude Console:

1. Choose **Full content** for **Span content**.
2. In the **Traces** section, look under **Advanced** and set **Maximum content size in MB**.

For spans from the SDK, the setting is `traces.max_content_bytes`, spelled differently in these languages:

| SDK language | Setting |
|---|---|
| TypeScript, Java, PHP | `traces.maxContentBytes` |
| C# | `Traces.MaxContentBytes` |
| Go | `option.WithOpenTelemetryTracesMaxContentBytes()` |

**The opposite case:** If your platform accepts larger payloads, raise the limit or remove it so that long prompts and responses stay whole. A full 1M-token context window takes about 4 MB.